Six tools deal with escalations when an incident.io workspace is managed from Claude. In alphabetical order they are `escalation_list`, `escalation_path_list`, `escalation_path_show`, `escalation_respond`, `escalation_show` and `escalation_stats`. They are part of the incident.io connector, and each one is named among the tools on that connector's page in the Claude marketplace on claude.com.